The baking times in a bakery chain's production agent changed on Tuesday, and two people disagree about the cause. One blames an agent run, the other a head-office script. The developer never added logging around those notes.

Claude Managed Agents memory stores (beta) already recorded it. Every mutation to a memory creates a memory version, an immutable record whose ID looks like `memver_...`. Versions exist to audit who changed what and when, and to inspect or restore an earlier snapshot. Writes that an agent makes to a `read_write` mount produce versions attributed to its session. This Python code lists one memory's history, newest first:

```python
versions = client.beta.memory_stores.memory_versions.list(
    store.id,
    memory_id=mem.id,
)
for version in versions:
    print(f"{version.id}: {version.operation}")
```

Retrieving an individual version adds its full `content`. Each version is kept for 30 days after it's written, and past ones might be deleted afterward.